`toolPolicy` is where an administrator restores approval prompts for connector tools in a third-party (3P) deployment of Claude Desktop. Version 20.3155.1 (2026-12-24) made the read-only tools of Microsoft 365 and some other known connectors, such as Slack and Linear, run without asking in chats and tasks. Setting a tool to `ask` in `toolPolicy` has Claude ask for it. The setting `mcpPersistentAlwaysAllowEnabled: false` does so for all of them, but it also ends saved approvals.